**Two different cache-read prices for Claude Sonnet 5.5 are floating around our team chat, ten cents and twenty cents. Which is right, and which one is in Anthropic's benchmark costs?**

Both were real at different times. Claude Sonnet 5.5 launched with cache reads at $0.20 USD per million tokens, and its current cache-read price is $0.10 USD per million tokens. A cache read is prompt content served from the prompt cache. For the Claude Sonnet 5.5 benchmark runs of September 24, 2026, Anthropic used the current $0.10 USD rate and applied it to each run's recorded token counts. These figures belong to Claude Sonnet 5.5 only; cache-read prices differ by model, so look up the rate separately for any other Claude model.